**Decision guide: does your workload suit prompt caching in the Claude API?**

Prompt caching lets a Claude API request reuse context that an earlier request stored. You enable it by adding `"cache_control": {"type": "ephemeral"}` to a text block. The Claude Cookbook prompt caching tutorial (August 14, 2024) names three situations where the feature is especially valuable.

- **A large document or codebase that stays constant across multiple queries.** A tool that answers many questions about one long report sends the same text each time, so the report is a candidate for caching.
- **A system prompt with detailed instructions.** Long instructions that accompany repeated requests can be stored once and read back.
- **A multi-turn conversation.** Earlier context can be cached as the exchange grows.

*What happens if you leave caching off?* In the tutorial's baseline call, which had no `cache_control`, `claude-sonnet-4-5` processed the whole input normally, about 187k tokens of Pride and Prejudice.

*How much speed should you plan for?* Two figures are on record, and they differ. The tutorial characterized a call that reads from an existing cache as 2-10x faster. Its measured single-turn result, obtained with the Anthropic Python SDK and `claude-sonnet-4-5`, was more modest:

- Non-cached call: 6.86s
- First cached call, which created the cache: 5.96s
- Second cached call, which read from the cache: 3.66s

That works out to 1.9x faster than the non-cached call, just below the quoted range. The test asked for a very short answer on purpose, because prompt caching only affects input processing time.

*When does it not help with latency?* A prompt that is sent a single time never reaches a cache read. In the measurements above, the cache-creating call took about as long as the baseline, and the gain arrived on the repeat.